**Q: When the Commit Commands plugin opens a pull request, I heard it fills in the description too, including something for testing. True?**

That is correct. The Commit Commands plugin, listed in the Claude marketplace, writes pull request descriptions, and its listing calls them comprehensive. Each description includes a summary and a test plan checklist. The listing counts this among the plugin's key features, in the words "comprehensive PR descriptions with summaries and test plan checklists", where PR stands for pull request. The command that creates pull requests is `/commit-push-pr`, and pull request creation requires the GitHub CLI (`gh`) to be authenticated.